A freelance developer is building a chat helper for a bakery chain that hosts its systems on Google Cloud. His to-do list is basic but long: get connected, send a first message, hold a back-and-forth conversation, show text as it arrives, and get answers in a shape his code can parse.

Those needs line up with "Accessing Claude with the API", the first module of the Claude Academy course "Claude with Google Cloud's Vertex AI". It has nine lessons. Accessing the API, Vertex AI Setup and Making a request get him started. Multi-turn conversations matches the back-and-forth, followed by System prompts and Temperature. Response streaming addresses showing text as it arrives, and the last two lessons, Controlling model output and Structured data, deal with the form of the answer. A quiz ends the module.